**Q: For logging, I've been recording the model I put in the request. Is that still accurate once fallback is turned on?**

Not always. With Claude's client-side fallback (beta SDK middleware that retries refused requests on models you list), the model you asked for may decline and another may answer. Log the model from the response, which names the one that actually answered. In the Python SDK that's `response.model`:

```python
response = client.beta.messages.create(
    model="claude-opus-5-5",
    max_tokens=1024,
    messages=[{"role": "user", "content": "How do I prevent buffer overflows in C?"}],
)
print("Served by", response.model)
```

Here `client` has the fallback middleware attached. The response also carries `fallback` blocks, which mark the handovers from one model to another. Server-side fallback likewise names the answering model and marks handovers with `fallback` blocks.